Portfolio-rebalance-review, a skill in Anthropic's Claude for Financial Advisors plugin, runs four reads on the analytics platform once the saved portfolio exists: allocation, risk, scenario and fund health. It benchmarks the risk read to the closest model that the allocation read returns. The reason is that the benchmarked call returns tracking error and the active contribution behind it, which turns an allocation difference into its impact instead of only naming the difference.